**One exit point to the API, two possible return shapes**

Every request that Anthropic's Python support chatbot sends to Claude passes through the same few lines, whether it is a first answer or a follow-up after a tool has run. Those lines call `self.anthropic.messages.create` with `model=MODEL`, `system=IDENTITY`, `max_tokens=max_tokens`, `messages=messages` and `tools=TOOLS`. A failure does not propagate to the caller as an exception, since it is caught and converted:

```python
except Exception as e:
    return {"error": str(e)}
```

Calling code thus gets either a response object or that dictionary from `ChatBot.generate_message(messages, max_tokens)`.